The athletedata plugin in the Claude marketplace lists seven tools whose names begin with `apple_health_get_`. They relate to Apple Health, one of the apps that the plugin connects to Claude:

```
apple_health_get_body_composition
apple_health_get_hrv
apple_health_get_resting_hr
apple_health_get_run_stream
apple_health_get_sleep
apple_health_get_vo2max
apple_health_get_workouts
```

In these names, `hrv` refers to heart rate variability and `resting_hr` to resting heart rate.